A translation agency's glossary assistant, running `claude-opus-5-6`, has piled up `terms.txt`, `terms2.txt` and `terms_old.txt`, each with overlapping entries. The developer wonders whether a tidiness rule should have been in the prompt from day one.

With the Claude API memory tool, which keeps files under `/memories` between conversations, that rule is present by default: the tool description already tells Claude to keep the directory organized, and repeating it isn't required. Reinforcement is meant for the case where clutter shows up anyway, as it has here. This note can be added to the prompt:

```text
Note: when editing your memory folder, always try to keep its content up-to-date, coherent and organized. You can rename or delete files that are no longer relevant. Do not create new files unless necessary.
```